**Rewording how a listing reads**

Amara, a product marketer, sees that the preview of her company's Claude plugin has a clumsy description. She wants to fix the wording and isn't sure where the text comes from.

Anthropic's directory reads a plugin's listing details from `plugin.json` and the README. The **Listing details** step in the developer portal at claude.ai/directory/manage shows how the plugin will appear. To change a field before submitting, someone edits `plugin.json` or the README in the GitHub repository and validates again. After the plugin is listed, its name and short description follow the version that's live, so a later change means editing `plugin.json` or the README and publishing a new version. Amara sends her wording to the engineer who maintains the repository.